A beekeeping cooperative collects hive-weight readings in one big file and has already uploaded it to Claude Platform from its C# backend. The agent is then asked to chart the seasonal trend and has nothing to read, because the run was started without any link to the upload.

Managed Agents attaches uploaded files when a session, one run of an agent in an environment, is created. The beta call `client.Beta.Sessions.Create` accepts a `Resources` list, and a `BetaManagedAgentsFileResourceParams` entry mounts the file named by its `FileID`. Below, `meta.ID` is the uploaded file's ID, and `agent` and `environment` were created earlier.

```csharp
using Anthropic.Models.Beta.Sessions;

var session = await client.Beta.Sessions.Create(new()
{
    Agent = agent.ID,
    EnvironmentID = environment.ID,
    Resources = [new BetaManagedAgentsFileResourceParams { FileID = meta.ID }],
});
```